**From a Slack conversation to an assigned ticket**

After a team has talked through a problem in Slack and agreed who owns it, the work still has to reach the tracker. A single message in the thread can request that: `@Claude file this thread as a ticket, assign it to the owner we discussed above, and post the link here.` Filing goes through the channel's issue-tracking connection, for example Asana, Jira or Linear, which an admin can add if it is missing. The feature that carries out the request is Claude Tag.